**Q: Edge cases for `continue: false` on Claude Code tool hooks: does the stop still happen if the tool fails, or finishes mid-stream?**

Yes to both. For `PreToolUse` and `PostToolUse` hooks, which run before and after a tool call, returning `continue: false` in the JSON output ends Claude's turn even when the tool call fails or completes while Claude is still streaming a response.

There is one exception: the stop doesn't apply when the permission check refuses a `PreToolUse` call. Remember also that `continue: false` ends the turn without blocking the `PreToolUse` call itself. Blocking takes `permissionDecision: "deny"` in the hook's output. If the hook runs inside a subagent, only that subagent stops.